The 1M token context window for Claude Sonnet 4 launched with beta support on August 12, 2025, on the Claude API and Amazon Bedrock. Two changes followed on August 26, 2025. The 1M token context window became available on Vertex AI, and Anthropic increased its rate limits for Claude Sonnet 4 on the Claude API.